**Troubleshooting: usage and cost reports return 403 although messages work**

*Product: Claude Models on Google Cloud (Anthropic managed)*

**Symptom.** An identity sends messages without trouble, but these requests fail with HTTP 403:

```
GET /v1/organizations/usage_report/messages
GET /v1/organizations/analytics/usage
GET /v1/organizations/analytics/cost
```

**Likely cause.** The identity has `roles/claude.user`. That predefined Google Cloud IAM role includes `messages.create` but no usage report permission. Swapping in `roles/claude.viewer` doesn't help, even though the failing calls are reads. Usage reports are one of three permission groups found only in `roles/claude.admin`. The other two are encryption keys (`externalKeys.*`) and compliance (`complianceReviewCases.*`, `complianceReviewNotices.list`, `complianceReviewItems.get`).

**Which permission is missing.** The first two routes both depend on `usageAnalytics.list`. The third route returns spend data and is checked against `costAnalytics.list`, a distinct permission. Treat usage and cost as two separate requirements when diagnosing the error.

**Fix.** Among the predefined roles, granting `roles/claude.admin` on the Google Cloud project supplies both permissions. The same grant also brings the encryption key and compliance permissions, so weigh that before applying it.

**If the report calls don't appear in audit logs.** Usage report routes use the Data Access log type, like memory store, deployment, Dreams and compliance read routes. Data Access logs are off by default and have to be turned on. Searching Admin Activity logs won't surface report calls. Those logs hold the encryption key routes under `/v1/organizations/external_keys`, reads included, and the route that responds to a Safety Case.